# Self-hosted Claude Managed Agents sandboxes on Kubernetes

Claude Managed Agents (CMA) supports self-hosted sandboxes, and a Kubernetes cluster is one place to run them. In this arrangement each session gets a pod of its own, run under the gVisor sandboxed runtime. The pods are managed by the Agent Sandbox controller, the project published as kubernetes-sigs/agent-sandbox.

## The unit of installation

Installation goes through a Helm chart called `cma-sandboxes`. Every sandboxes release, tagged `sandboxes-v<version>`, publishes the chart to this address:

```
oci://us-docker.pkg.dev/anthropic-public-registry/sandboxes/charts/cma-sandboxes
```

A single Helm release carries the sandboxes of one environment and occupies a namespace of its own. A team with two environments therefore installs two releases in two namespaces.

## Configuring the chart

Three parts of the chart help with writing a settings file. `values.yaml` documents every setting. `values.schema.json` refuses a setting whose name is misspelled. The `examples/` directory holds a complete settings file for each kind of cluster.

## What must exist first

The cluster has to supply three things before the chart is installed:

1. Nodes that can run gVisor.
2. The Agent Sandbox controller.
3. A CNI (the cluster's network plugin) that enforces NetworkPolicy.

The machine you install from has two requirements of its own: `kubectl` 1.27 or newer and `helm` 3 or newer.